**Troubleshooting: the Claude API cache probe exits with a non-zero status**

*Symptom.* A cache probe run against a new Claude API integration finishes with a failing exit code.

*What ran.* A cache probe is a throwaway script, written in whatever stack the project already uses, that tests prompt caching when there is no usage history to inspect. It takes one request typical of the workload, sends it two times with identical bytes, and compares the usage reported by the two responses. Each run spends real tokens and may execute the project's tools, so reruns belong in a scratch environment whenever those tools mutate state.

*What the status means.* The probe fails on one condition: the second response reports `cache_read_input_tokens` of zero. The repeated request matched the first byte for byte and still read nothing from the cache.

*What to read.* The exit code gives only a verdict. The detail is in the printout, which lists four meters for each of the two requests:

- `input_tokens`
- `cache_creation_input_tokens`
- `cache_read_input_tokens`
- `output_tokens`

*What to check.*

1. Confirm that the two requests really were byte-identical. If the script assembled the request twice, dynamic content above a cache breakpoint may have differed between the sends.
2. Compare the prompt's length with the minimum cacheable prefix. That minimum is set per model, so a short prompt that cached before a model change may not cache after it.
3. Where the platform offers cache diagnostics, add a `diagnostics` object to both requests, with `previous_message_id: null` on the first and the first response's `id` on the second. The response's `diagnostics` object names where the two requests diverged. On other platforms, diff the two payloads.